**One helper function, two Bedrock body layouts**

A shared helper that adds an end customer's user profile ID to Claude requests on Amazon Bedrock has to know which call it is building. For one call, the ID sits directly among the body's top-level fields:

```json
{
  "user_profile_id": "uprof_011CZkZCu8hGbp5mYRQgUmz9"
}
```

That partial body is the `InvokeModel` layout. The other call needs one more level, with `user_profile_id` placed inside an object named `additionalModelRequestFields`, and that is the layout for `Converse`. Both calls belong to Claude on Amazon Bedrock (`bedrock-runtime`).